**What did the IRC take away from its Claude pilot in Burkina Faso? Just that AI speeds up reporting?**

Speed was not the whole lesson, according to Kristy Crabtree, global lead of technology for programs at the International Rescue Committee (IRC). In Anthropic's customer story on the Claude Enterprise health dashboard pilot, she said: "The lesson from Burkina Faso is not simply that AI can make analysis faster." Her point came with two conditions, local expertise and appropriate safeguards: "It's that, when paired with local expertise and appropriate safeguards, it can help teams turn existing information into earlier action—strengthening how programs respond to the needs of the people and communities they serve."